**Setting `effort` explicitly when tuning Claude Fable 5.2**

`effort` controls how much Claude Fable 5.2 thinks, how many tool calls it makes, how long a turn takes and how many tokens it uses. Tuning starts by stating `effort` as `high` in requests, even though `high` is already this model's default on the Claude API. The same evals are then repeated at `medium` and at `xhigh`, so that results at all three levels can be compared.